**Q: There's a button with a little spark symbol on my Claude widget on Android. I figured it takes me back to whatever chat I had open last. Is that right?**

No, that button starts something fresh. The spark is Claude's icon, and it marks the main chat button of the Claude Android widget. Tapping it instantly begins a new conversation with Claude, so use it when you have a new question or topic. The widget's other two buttons, camera and microphone, also open new chats, adding photo capture or voice dictation respectively. A conversation launched from the spark button counts toward your usage limit. The widget is available on Android 8.0 Oreo and above.